**Q: What's the import for `GoogleCredentials`? I tried `com.anthropic.client.GoogleCredentials` and got nowhere.**

That class isn't under any `com.anthropic` package. `GoogleCredentials`, which you meet when working with the cloud platform artifacts of the Anthropic Java SDK, belongs to `com.google.auth.oauth2`:

```java
import com.google.auth.oauth2.GoogleCredentials;
```

The package you guessed, `com.anthropic.client`, is where `AnthropicClient` lives. As for the cloud setup around it, the platform's artifact, such as `anthropic-java-vertex` or the beta `anthropic-java-google-cloud` for Claude Models on Google Cloud (Anthropic managed), is added beside `anthropic-java` at the same version.